`budget_tokens`, the extended thinking budget on Claude Platform, affects prompt caching. Changing it makes cached messages miss and can make cached tools and system prompts miss too. A conversation on Claude Sonnet 4.6 with a cache breakpoint in the first message shows the effect. Request 1, with a budget of 4,000, wrote 1,370 to the cache and read 0. Request 2 kept 4,000, wrote 0, and read 1,370. Request 3 raised the budget to 8,000, read 0, and wrote 1,370 again.